A company builds a product on the Claude API, and some of its customers already have a Claude organization of their own. The company wants those customers' usage in the product charged to their organizations, while keeping the option to cover particular calls itself. This works when each customer links their organization to the company's app a single time, after which the company picks the payer request by request. The Claude Platform feature that provides this arrangement is Linked billing, currently in beta.